**Q: Everything on the Zoom RTMS media socket is base64, so transcripts need decoding as well?**

Not in the Zoom plugin's manual RTMS example (anthropics/knowledge-work-plugins). The media WebSocket, the RTMS data plane, labels its payloads by `msg_type`: 14 is audio, 15 video, 16 screen share, 17 transcript and 18 chat. The example decodes `content` from base64 into a buffer only for audio, video and share. Transcript and chat `content` is used directly as text alongside `user_name`. The audio and transcript handlers show the difference:

```javascript
function handleAudioData(msg) {
  const audioBuffer = Buffer.from(msg.content, 'base64');
  console.log(`Audio: ${audioBuffer.length} bytes from ${msg.user_name || 'mixed'}`);
}

function handleTranscriptData(msg) {
  console.log(`[${msg.user_name}]: ${msg.content}`);
}
```